Before a bash script can read individual settings of a Claude Code plugin, it needs the YAML block at the top of the settings file, without the `---` lines that surround it. That takes three steps: turn off automatic printing with `sed -n`, address the span between the first and second marker with `/^---$/,/^---$/`, and within it drop the markers while printing the rest with `{ /^---$/d; p; }`.

```bash
FRONTMATTER=$(sed -n '/^---$/,/^---$/{ /^---$/d; p; }' "$FILE")
```

This is the command given for `.claude/plugin-name.local.md` files by the parsing reference of the plugin-settings skill in the plugin-dev toolkit.